**Keeping scans short enough for your provider (Claude Desktop on 3P)**

An organization whose provider rejects requests over 200K tokens can hold skill scanning in Claude Desktop on third-party (3P) to the smaller limits: 100 KB and 400 KB for skills, with plugins scanned in parts under 400 KB. In `inferenceModels`, give every Claude Opus 5.5 and Claude Sonnet 5.5 entry `supports1m` with the value `false`. Entries for Claude Opus 5.6 and Claude Sonnet 5.6 need it too, and they need it before computers move to Claude Desktop 19.56994.0 or later. For the model picker and for users' sessions, the entry acts as though `supports1m` weren't set.